**Q: I figured `claude-opus-4-8` is the model ID on every provider, so one string should cover all our Claude apps gateway upstreams. True?**

Only on some. Each entry in the `models` list of `gateway.yaml` has an `id`, a `label`, and an `upstream_model` map that gives the model's ID on each upstream (inference provider). For Claude Opus 4.8:

```yaml
models:
  - id: claude-opus-4-8
    label: Claude Opus 4.8
    upstream_model:
      anthropic: claude-opus-4-8
      bedrock: us.anthropic.claude-opus-4-8
      mantle: anthropic.claude-opus-4-8
      anthropicAws: claude-opus-4-8
      vertex: claude-opus-4-8
      foundry: <your-opus-deployment-name>
```

The plain `claude-opus-4-8` applies on `anthropic`, `anthropicAws` and `vertex`. On `bedrock` the ID is `us.anthropic.claude-opus-4-8`, and on `mantle` it is `anthropic.claude-opus-4-8`. For `foundry`, the Claude apps gateway needs your own deployment name.